Someone who wants to go through their blood test results inside Claude can use a plugin from the Claude marketplace built for that purpose. Its listing describes three things it offers: each value compared with the lab's own range, a view of how each value changed over time, and the reference for any marker. The plugin is called Bloodwork.